**Q: Usually I approve a thread's request right on its card in my Cowork project. Today one request opened the task instead. Why the difference?**

Most approvals work the way you're used to: when a thread needs your approval, its card in the project says what Claude wants to do, and you can answer there. A few requests open the task first, because only the task's own card shows everything that you would allow. One example is a request for an artifact that can use your connectors without asking. These thread cards belong to Cowork projects in organizations that deploy Claude Desktop with their own model provider and have turned on the project coordinator.